Hamid is building an internal dashboard that shows his company's Anthropic organization invitations in a table with Next and Previous buttons. He had planned to pass page numbers, but he cannot find a parameter for them.

List Invites (`GET /v1/organizations/invites`, in the Claude API's beta organization API) pages with cursors instead. A cursor is the ID of an object that marks a position in the list. Passing an ID as `after_id` returns the page of results immediately after that object, and passing one as `before_id` returns the page immediately before it. Both parameters are optional strings.

The Next button sends `after_id`, and the Previous button sends `before_id`. This request fetches the page that follows one particular invite:

```bash
curl -G https://api.anthropic.com/v1/organizations/invites \
    -d 'after_id=invite_015gWxCN9Hfg2QhZwTK7Mdeu' \
    -H 'anthropic-version: 2026-10-21' \
    -H "Authorization: Bearer $ANTHROPIC_API_KEY"
```